**What's the JSON shape for `sandbox.credentials` in Claude Code? I want my kube config, git credentials and a token variable kept away from sandboxed Bash commands.**

The setting lives in `~/.claude/settings.json` and holds two lists. Entries in `files` have a `path` and a `mode`, and entries in `envVars` have a `name` and a `mode`. This version denies two credential locations and one environment variable:

```json
{
  "sandbox": {
    "credentials": {
      "files": [
        {"path": "~/.git-credentials", "mode": "deny"},
        {"path": "~/.kube", "mode": "deny"}
      ],
      "envVars": [{"name": "GITHUB_TOKEN", "mode": "deny"}]
    }
  }
}
```

These entries limit sandboxed commands. To stop Claude's Read tool from opening those files too, add a `Read` deny rule. Claude Code v2.1.341 and later already hide common credential locations by default, but other credential files and exported secrets stay exposed until you deny them.